A video-rendering shop wants its Claude agents to run commands on the render machines it already owns. The process that picks up jobs there currently borrows the lead developer's broad credentials.

That process is a self-hosted sandbox environment worker, and Claude Platform on AWS has a managed IAM policy made for it: `AnthropicSelfHostedEnvironmentAccess`. No narrower managed policy is sufficient to run such a worker. Attach it to the principal, meaning the IAM identity, that the worker authenticates as. It grants six actions:

- `GetEnvironment`
- `ProcessEnvironmentWork`
- `GetSession`
- `UpdateSession`
- `GetSkill`
- `CallWithBearerToken`

`ProcessEnvironmentWork` authorizes routes such as `GET /v1/environments/{id}/work/poll` and the `ack`, `heartbeat` and `stop` calls on a work item. `CallWithBearerToken` permits API key authentication. The policy has no `Get*` or `List*` wildcard, and it applies to `Resource: "*"`.